A bakery franchise's Claude plugin for costing recipes started rounding flour weights wrongly after Tuesday's release. The developer's first idea is to rebuild last week's code and upload it again as a new release.

That rebuild is unnecessary, because the Plugins API can point members back at an earlier version. The served version is the one members receive, and one request changes it in either direction:

```
POST /v1/organizations/plugins/{plugin_id}

{"served_version_id": "<the earlier version's ID>"}
```

Once the fix is ready and uploaded, the same endpoint promotes it with `{"served_version_id": "<the new version's ID>"}`. Earlier IDs can be found with `GET /v1/organizations/plugins/{plugin_id}/versions`.

The `POST` needs an Enterprise Admin API key, and it accepts the `write:plugins` scope. The Plugins API serves Claude Enterprise organizations only, which excludes Claude Console organizations and those with HIPAA readiness enabled.